Why might a long-standing key be refused by the Compliance API after a linked Claude Console organization accepts the Enterprise Frontier Safeguards (EFS) terms? Keys created before acceptance can hit "Key not restricted to the organization" or "Insufficient scope: Activity Feed". Create a Console Admin API key after acceptance instead. It reads this organization's activity only, with no view into other organizations under the parent. To confirm the API is on, look for `state.type` of `enabled` in the response from the Admin API's Get Compliance Settings endpoint.